Hana chose GitHub OIDC for her MCP Registry login, read that it needs no dedicated secret, and added none. She is now puzzled about how the job will push her package to npm. The registry credential and the package registry credential are separate things, and a GitHub Actions workflow that publishes to the MCP Registry (in preview) may need secrets for the package registry as well.

The npm example workflow publishes the underlying package before the MCP server, and that step needs a secret called `NPM_TOKEN` containing her npm token. The workflow hands it to `npm publish` under the environment variable name `NODE_AUTH_TOKEN`:

```yaml
- name: Publish package to npm
  run: npm publish
  env:
    NODE_AUTH_TOKEN: ${{ secrets.NPM_TOKEN }}
```

This step is identical in the OIDC, Personal Access Token and DNS versions of the workflow, so Hana adds `NPM_TOKEN` whichever login method she keeps.